**I ran across the name CAISey in the Claude marketplace and assumed it was a standalone app with no tie to any particular platform. Have I got that right?**

No. According to its Claude marketplace listing, CAISey is "an AI-assisted research and information tool embedded directly into the CAIS platform." It is therefore described as part of CAIS itself, the platform on which alternative investment products are made available. The listing's own words for its purpose are research and information, done with AI assistance. CAISey can also be added to Claude from the marketplace, where it gives CAIS platform users access to the alternative investment products data on that platform.